**Budget question: how much should I set aside for annotators to build a big training set before we automate ticket classification with Claude?**

Probably much less than you expect. The need for a massive labeled dataset belongs to traditional machine learning (ML) processes. Claude is already pre-trained, and it can classify support tickets effectively with just a few dozen labeled examples, meaning tickets paired with their correct category. That significantly cuts both the time and the cost of data preparation.

Having limited labeled data is in fact one of the key indicators that a large language model such as Claude fits your classification task better than a traditional ML approach. Set aside a sample of historical tickets as well, since you need those for testing the router you build on the Claude API.